Records are corrected, revoked keys are revoked again, and only the server is running. The engineer restoring the database behind a warehouse label-design service now wonders what to bring up next on self-hosted Claude Managed Agents, having stopped the team's own workers at the start.

Those workers come first. Start them, and then start the sandboxes. On Kubernetes, run this from the old archive's top directory, once per environment with its own release name, namespace and values file:

```bash
helm upgrade cma kubernetes/chart --namespace cma -f cma-values.yaml --wait
```

On Docker Compose, use the first terminal, not the one where the client's variables are set:

```bash
docker compose up --build -d
```

Either command permanently deletes the `/workspace` files of sessions created since the backup, so copy anything needed from them beforehand.